# Questions about launching Enterprise Managed Auth on a Claude connector

Enterprise Managed Auth (auto-connect) lets organizations on Claude Team and Enterprise plans connect users to a connector through signed identity assertions instead of OAuth consent.

**Can any directory listing be marked as supporting it?**
No. The mark goes only to Verified listings.

**When is a server ready to declare?**
It is ready when all pre-launch test cases pass for each assertion kind that it accepts, a customer's administrator can set trusted issuers in the admin settings, and the listing and setup documentation are published.

**We built express admin setup, where Claude registers the issuer after an administrator approves. What should succeed in testing?**
An administrator should reach a passing connection test with each kind of issuer. Each redirect to Claude should include `iss` in the way the metadata advertises. Repeating the setup with a different issuer should replace the issuers currently registered.

**Where is support declared?**
The listing's **Auto-connect** card in the developer portal (https://claude.ai/directory/manage) has a **Declare support** button. The developer selects **My server accepts ID-JAG tokens (jwt-bearer grant)**, which triggers a check of the server's metadata. ID-JAG stands for Identity Assertion JWT Authorization Grant.

**Do we have to accept both identity sources?**
No. **Identity sources your server accepts** takes **IdP-managed**, **Claude-issued**, or both. The setup documentation URL goes in **Setup guide for admins** before saving.

**Will Anthropic look at the declaration?**
A review is possible for any declaration before the listing is marked, and it is certain if the ID-JAG grant profile is missing from the server's metadata.